The Files API lets developers upload and manage files so that those files can be used across multiple Claude API calls. Its path on `https://api.anthropic.com` is `/v1/files`, which accepts both of these methods:

```
POST /v1/files
GET /v1/files
```

Reuse is the purpose: an uploaded file is meant to serve more than one call to the Claude API. The Files API is not among the beta APIs.